**How a back end bills customers out of the box**

A back end that has linked twenty customers through Linked billing can charge any of them using one credential: the operator service account's. Each request needs two things, the customer's user profile and `bill_to: "user_profile"` in `billing_policy`. No customer access token is sent, and it makes no difference if the customer's token ran out an hour ago. This tokenless behavior is the default and is called operator-only authentication. It belongs to Claude Platform OAuth, which is in beta, so its parameters and behavior can change.